# Where do I click? A task finder for the parent organization console

The console at admin.claude.com belongs to the parent organization, which represents your company in Claude's centralized management (beta, Enterprise plans). Child organizations are the individual Claude organizations under it.

| Task | Page | Action |
|---|---|---|
| Look up a child organization's type (such as Claude Enterprise, Claude Team, or Claude Platform) and ID | Organizations | Read the list |
| Bring an existing organization under the parent | Organizations | "Invite" under Merge organizations |
| Block new organizations and personal accounts on verified domains | Organizations, under Security | Turn on Restrict organization creation |
| Check an organization's HIPAA status | Security, in the side menu | Read the list |
| Keep outside accounts from connecting connectors with your email domains | Domains | Turn on Restrict verified-domain connectors to your enterprise |
| Create a group by hand | Groups | "Add group" |
| See who administers the parent, or give someone a parent role | Admin roles | "Add admin" |

A few conditions apply. Invites are self-serve for Claude Platform organizations and Team plans on one of your verified domains, whereas a Claude Enterprise organization goes through your account team. The connector restriction covers supported connectors, among them Google Drive, Gmail, Microsoft 365, and Slack, and targets Claude accounts outside your enterprise.

On the Groups tab, each group appears with its member count, and you can search by name or filter by source. A hand-made group can be renamed and have members added or removed by name or email. A group with a SCIM badge is synced from your directory and gets its name and members from the identity provider. To delete a group, use its actions menu.